A coding agent tells Claude that job 12 has started, gets an empty reply, and discards it. The tests then finish. The developer appends the outcome to the "still running" note, and Claude pauses again without reporting the failure.

With async tools on the Claude Messages API, that note is the call's first running result (`status: "running"`). After a response is left out of `messages`, the final result goes in the same `user` message, which allows one result per call. The API accepts a block with both texts, but wording that says the work is still running can lead Claude to call `wait`, the tool for pausing until results arrive, and skip the outcome.

Replace the block with the new result alone, keeping the job ID:

```json
{
  "role": "user",
  "content": [
    { "type": "tool_result", "tool_use_id": "toolu_01", "content": "Job 12: 227 passed, 1 failed: test_login" }
  ]
}
```